`$client->beta->sessions->resources->update` rotates the authorization token of a GitHub repository mounted on a Claude Managed Agents (beta) session. The PHP SDK method takes the resource ID first, then the named arguments `sessionID` and `authorizationToken`. The resource ID comes from `$client->beta->sessions->resources->list`. In this example the repository is the first listed resource.

```php
$listed = $client->beta->sessions->resources->list($session->id);
$repoResourceId = $listed->data[0]->id;

$client->beta->sessions->resources->update(
    $repoResourceId,
    sessionID: $session->id,
    authorizationToken: 'ghp_your_new_github_token',
);
```